**Questions and Answers on Data Management in the NIH/FDA Protocol Template**

These answers concern Section 10.1.9.1 of the Phase 2 and 3 protocol template used by the clinical-trial-protocol skill in Anthropic's anthropics/healthcare repository.

**What must the protocol say about data capture?**
It gives the capture type(s), relevant data standards or common data elements, and the expected submission time for case report forms (CRFs). It also specifies paper or electronic capture, distributed or central capture, and batched or ongoing processing. The MOP or the data management plan holds further detail on source documentation, CRFs, instructions for completing forms, data handling and data monitoring.

**Which references apply to standards?**
The list of planned standards, formats, terminologies and their versions covers collection, tabulation and analysis of study data. The template refers authors to the Study Data Technical Conformance Guide, the FDA guidance "Providing Regulatory Submissions in Electronic Format — Standardized Study Data", and the FDA guidance on human pharmaceutical product applications and related submissions using the eCTD specifications.

**What counts as source data?**
Source data are the information and original records needed to reconstruct and evaluate a trial. The non-exhaustive examples include x-rays, hospital records, clinical and office charts, memoranda, laboratory notes, pharmacy dispensing records, automated instrument data and audio recordings of counseling sessions. Also listed are participants' memory aids or evaluation checklists, microfiches, photographic negatives, microfilm or magnetic media, copies or transcriptions certified after verification as accurate and complete, and participant files kept at the pharmacy, laboratories and medico-technical departments.

**How do paper worksheets relate to the electronic CRF (eCRF)?**
In the customizable example text, hardcopy study visit worksheets serve as source document worksheets, and source documents should be neat and legible. Any eCRF data derived from source documents should be consistent with them.